**Why does binder-gauntlet spend predictions on sequences that aren't even my designs?**

Those are the controls. The binder-gauntlet skill in anthropics/life-sciences requires every validation protocol to be run first on positive and negative controls, through the same pipeline as the designs, with the controls' numbers reported beside the designs' numbers. Its reason is stated directly: "A pipeline that cannot separate a known binder from a scrambled sequence is not evidence." The controls are check A3. The skill says to run them early, and again through each protocol the first time that protocol is used, so that every later number has a reference.